**Pull request description: enforcement sync for user profiles**

**Summary.** This change prepares our service to track enforcement actions (restrictions and bans by Anthropic) on Claude API user profiles. It has a webhook path and a listing path. The webhook path relies on organization webhooks, which are in beta, and it stays idle because Anthropic doesn't send user profile events.

**Webhook path.** The fixture follows the event format:

```json
{"type": "event", "id": "whe_4f2a9c1e7b3d5a8f0e6c2b9d1a7f3e5c",
 "created_at": "2026-10-15T17:02:41Z",
 "data": {"type": "user_profile.enforcement_action_opened",
  "id": "uprof_011CZkZCu8hGbp5mYRQgUmz9",
  "enforcement_action_id": "enac_011CZkZEq4TnWb7xLfRgPm2v",
  "organization_id": "org_011CZkZBj9RsYd3wNcHvKq6t"}}
```

Routing switches on `data.type`, since the top-level `type` is just `event`. The handler then fetches the profile in `data.id` and stores its current state. We don't derive state from sequence, because events might arrive late or out of order. The fetch is safe to trust: an event goes out only after the profile shows the change, so we see that change or a later one, and a resolved action is already gone from `enforcement_actions`.

**Listing path.** No opened event comes for an action that began before we registered our endpoint or before Anthropic turned on delivery for our organization. Those actions are still on the profiles, so the job lists profiles filtered by `enforcement_status[]=restricted` and `enforcement_status[]=banned`.

**Please check in review.** The paging loop exits only when `next_page` is `null`. An earlier draft exited on a page smaller than `limit`, which was wrong, because short and even empty pages might appear partway through the list.